Bad actor mode, the batch mode of the Claude for Manufacturing breakdown-diagnosis skill that ranks assets, has a firm rule for plants with no maintenance history. Claude is to say that the ranking cannot be produced and what would be needed to produce it. It must not substitute the downtime log alone, which describes stoppages rather than assets. The skill explains that a ranking built only from stoppages misses every failure caught before it stopped the machine, "which is exactly the population a good PM programme creates." PM stands for preventive maintenance.